**Reference table: verdicts for a prompt edit in a Claude cost search**

Suppose a Claude agent repeats the same tool lookups, and a prompt edit is proposed with the prediction "this edit removes duplicate lookups." An eval-driven cost search judges it against the incumbent, meaning the configuration already in place. Two thresholds must exist before the run: a named band around the incumbent's score for the held-out result, and a cost margin tied to a stated pricing basis. For this prediction, the mechanism gate is met by a lower count of tool calls.

| Held-out score | Cost | Tool calls | Verdict |
|---|---|---|---|
| Inside the band | Cheaper beyond the margin | Fewer | Adopt |
| Inside the band | Tied with the incumbent | Fewer | Reject: an edit that didn't bite |
| Inside the band | Cheaper beyond the margin | Unchanged | Reject: unexplained confound |
| Outside the band | Cheaper beyond the margin | Fewer | Reject: quality gate failed |

The second row surprises people. The edit did what it promised, yet a tie is not "strictly cheaper beyond the margin," so the incumbent stays.

The table is usable only because the band and margin were fixed in advance, which gives "inside" and "beyond" a definite meaning.

An "Adopt" verdict promotes the edit without supplying the reported saving. The search chains three selections, each evaluated on the data that chose it, and their scores together exaggerate the overall gain. The headline comes from the Step 5 joint confirm of the full model, prompt and effort configuration, which has to clear the quality-band, cost-margin and mechanism gates in its turn.